Session events are the record from which the reference custom tool loop, a TypeScript client for Claude Managed Agents (beta), keeps the state of each tool call. Since those events belong to the session, the loop can lose its connection or be started in a new process and still work out where each call stands. One consequence needs planning: a tool that was in progress when the old process died is run again after the restart. Tools used with the loop must tolerate being repeated.